**What should happen on our cutoff day when we leave Claude Enterprise?**

*We're moving from Claude Enterprise to Claude Desktop on our own cloud provider. Network wants to block claude.ai at 9 a.m. on cutoff day. Anything we should do first?*

Yes. On the cutoff date, have users finish their work in claude.ai and run the history import into Claude Desktop on 3P (the desktop app routed through a third-party provider) one last time. Both need to happen before the block, because sign-in import needs claude.ai. If you manage devices with the Enterprise Admin Console, don't block claude.ai at all; limit it with Tenant Restrictions.

Also keep your own admin access after the cutoff date. You will still need it to run final exports and to remove users from the Claude Enterprise organization.